**I keep seeing agent tools expose their services as files and folders. Is there a reason MCP would build filesystem features on Resources when it could start fresh?**

The MCP Filesystems Working Group charter gives two reasons. Agent platforms are converging on presenting services to models as filesystems, which is the trend you noticed. Resources in the Model Context Protocol also already address content by URI, and the specification defines the `file://` scheme as identifying "resources that behave like a filesystem". With that scheme already in the protocol, the working group extends Resources with filesystem semantics so clients have one interface for filesystem-shaped content.